A novelist's writing companion has been in one conversation for weeks. It was summarized once, the history has grown long again, and the developer is planning to stack a second summary beside the first and stitch them together by hand.

Stitching is unnecessary with Claude API compaction (beta, header `compact-2026-09-04`), because a compacted conversation can be compacted again. The new compaction block covers the old summary along with every message that follows it in the compaction request. Whatever turns she leaves out of that request become kept turns of the new block, meaning they follow it in later requests.

She sends the old block plus the older chapters' discussion for compaction and holds back the latest exchanges. Later requests carry the new block, then those exchanges unchanged. On a model with preserved thinking, such as claude-fable-5-2, their thinking can stay valid if the usual conditions hold.